**I came back to Claude Code after a long break and it had stopped watching my artifact. Do watches time out?**

Some do. Claude Code 2.1.283 changed artifact watching so that a watch armed automatically ends once 3.5 hours pass with no activity. The limit is stated for those automatic watches, not for a watch you asked for yourself. Getting the watch back is simple: publish the artifact again, or watch it again, and the watch is re-armed. If yours was armed automatically and your break ran past 3.5 hours without activity, that accounts for what you saw.